A subtitle-adaptation tool takes too long per episode, and its developer is looking for a dial that makes Claude "type faster". A colleague suggests turning down how hard the model works.

The setting in question is effort on the Claude API, and it helps in a different way than the developer imagines. Effort controls how many tokens the model spends: thinking, text and tool calls, in proportions that differ by model. A lower level trades some capability for fewer tokens. Each call gets shorter because there is less to write, while output speed, the rate at which tokens come out, stays about where it was.

So the subtitle tool may finish sooner at a lower level without the text streaming any faster. Because some capability is given up, the developer should sweep the levels on an eval and check that the adapted subtitles still hold up.